**Q: I look after a few legal entities at Clear Street and honestly lose track of what I can see. Can Claude help me list them and go through their activity for a particular stretch of dates?**

Claude can do both through the Clear Street Studio connector. As reference data, the connector lists the accounts and entities that you have access to, which answers the question of what you can see. For account activity, it searches over a date range, and the search can target either an account or a legal entity. You could first ask Claude which entities are available to you, then ask for one entity's activity between two dates.